**Two ways to signal urgency to a Claude agent team**

An agent team can be told that time counts either with words or with a number. The Python Claude Cookbook notebook "Multi-agent teams under latency pressure and budgets" (September 18, 2026) keeps these as separate arms of `run_team`. Pressure adds one sentence to the end of the lead's question and each helper's brief. A budget adds no words and changes only the clock line, for example `[elapsed 252s / 600s]`, since `TeamClock` carries the budget. The default model is `claude-fable-5-1`, and the approach is not fully tested on Claude Opus 5 and earlier models. The pressure sentence is the constant `TIME_MATTERS`:

```python
time_matters = TIME_MATTERS if latency_pressure else ""
```